Legacy ZDR, Anthropic's legacy zero data retention arrangement for the Claude API, covers Claude Code under two conditions. Claude Code must be used with pay-as-you-go API keys from a Commercial organization, and that same organization must have the arrangement. Your contract terms or your Anthropic account representative can confirm whether it does. One exemption applies: if metrics logging is enabled in Claude Code, productivity data such as usage statistics may be retained.